Setting up a first cluster run, a DevOps engineer hits two errors in a row: the container will not download, and once it does, it cannot write its results. The Binder Gauntlet cluster troubleshooting table, from Anthropic's anthropics/life-sciences repository, covers both. `ErrImagePull` or `ImagePullBackOff` points to a wrong image name or a namespace that cannot read the registry. He checks the image line in `TOOLS.md` and adds `imagePullSecrets` to both manifests, which are modelled on `workspace.example.yaml` and `gpu-job.example.yaml`. Permission denied when writing under `/work`, the mounted work volume, likely means the image runs as a non-root user while the fresh volume is root-owned. The fix is to set `securityContext.fsGroup` to the image user's group, again in both manifests.